After a SPIFFE workload presents its JWT-SVID to Anthropic for Claude API access, the response tells you whether to continue or to open the Claude Console. A token starting with `sk-ant-oat01-` in `access_token` means the exchange worked. A `401` `authentication_error` saying only `Authentication failed` means it was denied, with no explanation in the response itself. In that case visit `platform.claude.com/keys/workload-identity?tab=history`, the authentication history page, to read the deny reason.